To tell whether the token limit cut off a Claude Messages API reply, look at the response itself. A request that sets `max_tokens` to `1` can come back with these fields:

```json
{
  "stop_reason": "max_tokens",
  "usage": {
    "input_tokens": 42,
    "output_tokens": 1
  }
}
```

One token was produced, and then the request's limit ended the response. A different value, such as `end_turn`, appears when the limit isn't what ended it. The counts come from `usage`, and the field to test is `stop_reason`.